Managed Agents is one of the runtime paths in Anthropic's commerce-agents repository. It works on the Anthropic API, which is the default, and on an in-house gateway when that gateway is a pass-through proxy for the deploy script and the session endpoints. The deploy script takes its endpoint from this variable:

```
ANTHROPIC_API_URL
```

Because Managed Agents runs on Anthropic-operated infrastructure, the path has no GCP Vertex AI, AWS Bedrock, or Microsoft Foundry variant.